The skill business-context-audience-segments, included in the Business Context Skills - Automations.app plugin on the Claude marketplace, drafts two things for use in analysis: business audience definitions and segment inclusion rules. Its listing attaches a condition to this work, stating that the skill does it without profiling individuals or exposing personal information.